The closing-checklist skill in Anthropic's claude-for-legal corporate-legal plugin defines when a blocking item is at risk. It tells Claude to estimate the time-to-complete for each blocking item and then apply this test:

`(due date - today) < estimated time`

An item that meets the test has fewer days left before its due date than it is expected to need, so it counts as at risk. The skill places these items at the top of every status report.